**Why an API key fails when reading an MCP tunnel in Terraform**

An API key will be refused when a Terraform configuration tries to read an Anthropic MCP tunnel, and so will an `ant auth login` login. The credential that the API accepts for tunnels is a workload identity federation token carrying either the `org:admin` scope or the `workspace:manage_tunnels` scope. This requirement applies to `anthropic_beta_tunnel`, the data source in the Anthropic Terraform provider (`anthropics/anthropic`) for tunnels that give Anthropic a route to MCP servers in private networks.